**Finding out whether your location is covered for API use**

Someone planning to build with Claude may first need to confirm that their location is one where API use is supported. The place to check is Anthropic's website, which is where updates on this question appear. The product involved is the Claude API, and Anthropic supports using it in a number of locations. Because updates may come later, an earlier answer about Claude API availability is worth checking again on the website.